**Correcting an agent's course from the terminal**

Imagine watching a Claude Managed Agents session take the wrong approach. You can interrupt the running agent with Esc and then type new instructions, using Alt+Enter or Ctrl+J to break them over several lines, and send them with Enter. These key bindings belong to the terminal view of `ant beta:sessions connect` (`ant` CLI 1.32.0 or later). The interruption is delivered as a `user.interrupt` event and the typed text as a `user.message` event.